After an acquisition, a recipe-box company owns two Claude organizations, and the older one has workspaces for staging and production. Its meal-planning agent runs in the older organization's production workspace. The developer assumes that the staging key counts as foreign and that the acquired brand's key counts as in-house.

Both assumptions are backwards. For the Claude API restrictions on cloud sandboxes with `limited` networking in Claude Managed Agents (beta, header `managed-agents-2026-04-01`), the terms mean this:

- **The session's organization** is the organization that runs the session, including all of its workspaces. The staging key belongs here.
- **Another organization** is any other Claude organization, including a second one that the same company owns. The acquired brand's key belongs here.

One exception exists: API keys and access tokens from trusted organizations don't count as another organization's, unless the call triggers a Claude Code routine.